Gwendolyn recently joined a logistics company as a finance administrator. At her previous job, colleagues watched their Claude session and weekly limits closely. Here nobody mentions a cap, and she has been asked to keep an eye on what the company's use of Claude adds up to.

Her new employer is on a usage-based Claude Enterprise plan. Organizations on this kind of plan have no specific usage limits and are charged based on consumption. That consumption can be tracked in Settings > Usage, at claude.ai/settings/usage. The arrangement differs from seat-based Enterprise plans, where the same page shows progress bars for five-hour session and weekly usage limits, as it does on Pro, Max, Ultra and Team (verified Ultra accounts see no five-hour session limit). For Gwendolyn, the thing to watch is consumption, because it determines the charges.